Marcus is a freelance contractor who moves between two clients' codebases during the week. Before he switches back and forth from inside Claude, he wants to know whether his actions leave anything changed behind them.

With the Graphify plugin for Claude, two actions can have lasting effects. Selecting a workspace can change the default on his Graphify account, so the choice may outlast the task he made it for. The plugin's tools include `list_workspaces` and `set_workspace`.

The second effect concerns repository memory, Graphify's store of saved decisions, constraints and notes. When trail capture is enabled, some queries can also save the query's intent as repository memory. In that case a question Marcus asks about the code may add to memory even though he never explicitly saved a note. This applies only to some queries, and only with trail capture on.